**Q: How do I get the MCP Inspector in the terminal instead of the browser? And can I open two modes at once?**

Pass a mode flag to the `mcp-inspector` launcher. There are three: `--web` for the web client, `--cli` for the command-line client, and `--tui` for the terminal interface. With no mode flag you get `--web`, which explains why the web client has been starting for you.

```bash
mcp-inspector --tui
```

A single invocation accepts only one mode flag. If you give it more than one, such as `--web` together with `--cli`, the launcher fails with this message:

```
Specify at most one of --web, --cli, or --tui.
```